**No Permission mode in the message box: what governs Gmail changes**

A conversation with no **Permission mode** to set still has rules for the Gmail connector: Claude goes by the connector's **Tool permissions**, where tools that make changes start at **Needs approval**. This situation arises when the Claude message box offers both **Chat** and **Cowork** and the conversation was started in **Chat**.